A developer building a price-comparison assistant lets Claude open retailer pages, and her logs show addresses like `example.com/deals` with no scheme. She also worries that a hostile page could steer the browser toward a `file:` address.

In Claude Platform's browser use tool (`browser_toolset_20260801`), page loading belongs to the `navigate` member, which takes `url` and an optional `tab_id`. It loads an `http` or `https` URL, or moves through history when `url` is `"back"`, `"forward"`, or `"reload"`.

Her executor, the application code that runs Claude's calls, applies the rules. A URL without a scheme is treated as `https://`, and any other scheme gets an error result. The API doesn't filter URLs, so the executor should check the scheme with a URL parser. On success it returns a short acknowledgment, adding a `browser_state` block when the tab's URL or title changed.